**`${user_config.*}` references that cause Claude Code plugin errors**

A `${user_config.*}` reference triggers a plugin error in Claude Code in three places: a shell-form command, the command of a plugin monitor, and the `headersHelper` of an MCP server. Each place has its own message, listed in the same order:

```
references ${user_config.*} in a shell-form command
Monitor "<name>" from plugin <plugin> references ${user_config.*} in its command
headersHelper for MCP server '<name>' references ${user_config.*}
```